The deal closed on Friday, and a legal operations manager at an engineering firm now has to track what comes next: approvals still owed by counterparties, many contracts to move over, and an update for leadership each week.

Anthropic's Corporate Counsel Plugin (`corporate-legal`, in the claude-for-legal repository) handles post-closing integration through a command in its M&A module:

```
/corporate-legal:integration-management
```

It provides four things. There is a phased workplan organized around Day 1, 30, 90 and 180. A Required Consents tracker carries the deadlines from the purchase agreement. Contract assignment at scale works from either a repository or a manual list, so the manager can supply a hand-built list if the contracts are not in a repository. Weekly status reports cover the recurring update. As with everything from the plugin, a lawyer reviews the drafts.